A small team building inventory software already has an agreement with Anthropic under which its Claude API prompts aren't stored after each response. Now the developers want to try Claude Code on their repository, and they wonder whether the agreement stretches that far.

It does under specific conditions. The agreement must be a legacy zero data retention (Legacy ZDR) arrangement for the Claude API. Claude Code used with pay-as-you-go API keys from a Commercial organization is covered when that same organization holds the arrangement.

The team should confirm Legacy ZDR by checking its contract terms or asking its Anthropic account representative, then run Claude Code with pay-as-you-go keys from that Commercial organization. One exemption remains: with metrics logging enabled in Claude Code, productivity data such as usage statistics may be retained.